**Limiting Claude Code's tools in a GitHub Actions step**

The tools available to Claude Code in a workflow step are kept narrow in the anthropics/claude-code repository. Its `CLAUDE.md` says a job should be allowed only the tools it needs, and an existing `--disallowedTools` list on a step must remain. A permission setting applies as well, to steps with `uses: anthropics/claude-code-action` and to local actions that take a `claude_args` input. Each of those steps puts this argument in `claude_args`, which selects auto permission mode:

```
--permission-mode auto
```